**Before we contract with a provider or bring on a trial investigator, can Claude do the background check on their credentials?**

Claude can do part of it with the NPI Registry connector. Before onboarding, contracting or referral, it can check a US provider's credentials, specialty and practice location. If you have the National Provider Identifier (NPI), try "Validate NPI 1043248818 and show me their credentials and specialty." For a clinical trial investigator known by name and state, try "I have a clinical trial investigator named Dr. Sarah Johnson in Minnesota. Can you find her NPI and verify her credentials?" The check stops short of licensure. License numbers and states on a record are provider-reported, so confirm with the state licensing board that a license is active.